Eighty percent is the compliance level that places a participant in the per-protocol population: those at ≥80% compliance with the study intervention are its members. The same ≥80% is described as the level "typically" expected of participants. Both uses of the number appear under "Acceptable Compliance Threshold" in the instructions that Claude follows when drafting a trial protocol with the clinical-trial-protocol skill from Anthropic's anthropics/healthcare GitHub repository.